**`owner_user_id` on List Plugins**

`owner_user_id` is an optional string query parameter of List Plugins (`GET /v1/organizations/plugins`) in the Claude API. It limits the response to Plugins in one member's personal plugin marketplaces. The member's ID is prefixed `user_`, and the ID of a removed member is accepted. The endpoint is available to Claude Enterprise organizations only, excluding those with HIPAA readiness enabled.

```bash
curl 'https://api.anthropic.com/v1/organizations/plugins?owner_user_id=user_01WxYzAbCdEfGhJkMnPqRsTu' \
    -H 'anthropic-version: 2026-10-21' \
    -H "Authorization: Bearer $ANTHROPIC_API_KEY"
```